**Q: I've been in banking a long time and remember when everyone just asked whether AI would make things up. What are Hebbia's customers asking now?**

Divya Mehta, Hebbia's founding product manager, said in July 2026 that two or three years earlier the questions were defensive, about hallucinations and whether the math was right. "Today, those conversations have changed completely," she said. "They're: how can I automate more of my workflow? How do I sequence more steps together? How can I generate ten, fifteen, twenty slide decks in one click with high fidelity and consistency?" She hears the value of speed in those customer conversations: "Compressing the deal lifecycle has a massive impact on a firm's ability to compete for those investments."